**Q: I'm new to HR and trying to picture this. When would someone actually reach for Claude with BambooHR connected?**

The BambooHR listing in the Claude marketplace names four situations where it considers the connection useful. The first is answering a people question in the middle of another task. The second is pulling headcount or turnover numbers before a meeting. A third is clearing a backlog of time off requests, which Claude can approve. The last is checking a candidate's status without opening the ATS, the applicant tracking system that holds hiring records. These are the listing's own examples of how the connection gets used.